Existing links, permissions and settings carry over unchanged for organizations on Claude's Team and Enterprise plans, by Anthropic's account. The company made that statement on Dec 10, 2026 in the Claude changelog, in the entry that announced a menu with collapsible sections and some moved or renamed items. The update it was describing is the new Organization settings menu.